**Finding out which input a connector is missing**

A connector may need a signed-in owner's account (`owner_account`), an owner's confirmation of its unverified publisher (`publisher_confirmation`), a choice of sign-in method or other install settings (`install_settings`), the organization's own OAuth client (`oauth_client`), an organization-specific URL (`organization_url`) or a choice of URL (`url_choice`). More values may be added to this list, and whichever one appears, an owner has to enable the connector in claude.ai. The Claude Platform's beta Connectors API reports the value in the `setup` field of `BetaConnectorRequiresSetupErrorDetails`:

```json
{"error_code": "connector_requires_setup", "setup": "oauth_client"}
```